A board-game publisher has an agent rewrite a rulebook until it passes a clarity rubric, with a spending cap on each run. One run stalls at the cap, a designer clicks Abort, and the run log shows no trace of the click.

This is expected in Claude Managed Agents. The rewrite loop is an outcome, a rubric-graded iteration started with `user.define_outcome`. While the session is paused at its budget (`stop_reason: budget_reached`), a `user.interrupt` is accepted but ignored. It is never persisted, it changes nothing, and it does not mark the active outcome as interrupted.

Had the designer clicked Abort outside a budget pause, the interrupt would have forced the session into `idle` and marked `span.outcome_evaluation_end.result: "interrupted"`. The publisher's tool should not wait for that result at a budget pause, because an ignored interrupt does not produce it.